`pip install "anthropic[mcp]"` adds the client-side MCP helpers to the Anthropic Python SDK, and it needs Python 3.10 or later. The helpers convert Model Context Protocol (MCP) objects from your own client into Claude API types:

```python
from anthropic.lib.tools.mcp import (
    async_mcp_tool,
    mcp_message,
    mcp_resource_to_content,
    mcp_resource_to_file,
)
```

`async_mcp_tool(tool, mcp_client)` produces a tool for `client.beta.messages.tool_runner()`. `mcp_message(message)` converts a prompt message. `mcp_resource_to_content(resource)` returns a content block, and `mcp_resource_to_file(resource)` returns a file object for upload.